An open-source maintainer, Kwame, gets a contribution as pull request 1234. He has been copying diffs into a Claude Code prompt and asking whether anything looks broken, which is clumsy for larger changes.

The `/review` command in Claude Code takes the target directly. It is an alias of `/code-review`, which checks a diff for correctness bugs. With no target it reviews the current diff. Given a PR number, a branch, or a path, it reviews that instead.

```
/review
/review 1234
```

When a contribution is big enough that Kwame wants a deep review, he runs `/code-review ultra`, a multi-agent review in the cloud. He may also see `/ship:review` in a teammate's notes. That name is one more alias for `/code-review`, so `/review`, `/ship:review` and `/code-review` all lead to the same review command.